Moving a computer-use agent to Claude Haiku 5.5 on Google Cloud or the Claude API means changing its tool declaration, because `computer_20250124` draws a 400 there. The type to send is `computer_toolset_20260801`. If the agent's requests also rely on server-side fallback, that part has to be dropped as well. Claude Haiku 5.5 has no such fallback, and the field it rejects with a 400 is `fallbacks`.